**`include_archived=true` and the timing of the agent list**

```
GET /v1/agents?include_archived=true
```

An administrator reads every page of this list on a self-hosted Claude Managed Agents server before a database restore, noting agents whose `status.type` is `pausing` or `paused`. Those agents get paused again afterwards. On Kubernetes, the list is read a second time just before the servers are stopped. When no server is running, start the new release's servers alone in order to read it. Delay the read until after the restore only when those servers can't start.